**I wait for Claude's long answer, fire the follow-up 90 seconds later, and still miss the prompt cache. Bug?**

Probably not, if the answer was slow to generate. The lifetime of a Claude prompt cache entry is counted from the moment the writing or reading request begins. The end of the response doesn't restart anything, so generation time comes out of the TTL (the entry's time to live).

Suppose the answer took 4 minutes on the default 5-minute TTL. About 1 minute remained when the response finished, and a follow-up sent 90 seconds later began roughly 5.5 minutes after the first request started. The entry had already expired. Compare the start timestamps of the two requests, because the idle time after a response understates the real gap.